A model gateway's address and credential are the first two things to check in self-hosted Claude Managed Agents when every turn fails and the server sends its model calls through that gateway. Confirm that the server points to the right address and uses the right credential. The gateway's own log is the next place to look, because it can show that the gateway refuses part of the request.